**Claude Agent SDK v0.1.0**

Claude Agent SDK v0.1.0 is the version that introduced breaking changes for users migrating from the Claude Code SDK. The goal of those changes was better isolation and more explicit configuration. They include the Python rename of `ClaudeCodeOptions` to `ClaudeAgentOptions` and the switch to a minimal default system prompt in place of Claude Code's. Anyone migrating a TypeScript, JavaScript or Python project should review them and adjust code as needed.